**Requirements matrix: answering a product manager's wish list for Claude on Bedrock**

A product manager asked whether a planned sales-research assistant could run on Amazon Bedrock's `bedrock-runtime` endpoint, the one that exposes Claude through the `InvokeModel` and `Converse` APIs. The engineer answered line by line.

| Requested capability | Claude Platform feature | On `bedrock-runtime` |
|---|---|---|
| Chat with the user | Messages API | Supported |
| Reason before answering | Thinking | Supported |
| Point to supporting passages | Citations | Supported |
| Return data in a fixed shape | Structured outputs | Supported |
| Edit files, run shell commands, keep memory, operate a computer | Text editor, Bash, Memory and Computer use tools | Supported |
| Search or fetch web pages, execute code, consult an advisor | Server-side tools: web search, web fetch, code execution, advisor | Not supported |
| Read a brochure or image from a link | URL sources | Not supported |
| Reference uploaded files | Files API | Not supported |
| Run bulk jobs | Message Batches | Not supported |
| List models, administer the account, report spend | Models, Admin, Compliance, Usage and Cost endpoints | Not supported |
| Use packaged agent building blocks | Agent Skills, MCP connector, programmatic tool calling | Not supported |
| Host the agent | Claude Managed Agents | Not supported |

The verdict was that the conversational core fits: thinking, citations, structured outputs and tool use are all there. The research half of the plan does not fit as written, since it assumed built-in web search, documents supplied by URL and the MCP connector.

The engineer added one instruction for future requests. When a capability isn't in this matrix, open that feature's page and check its Availability entry named "Amazon Bedrock (`bedrock-runtime`)", which is how this endpoint is labeled there.